`DELETE /v1/organizations/service_accounts/{service_account_id}/workspaces/{workspace_id}` removes one explicit workspace membership from a Workload Identity Federation service account, the non-human identity that federated tokens act as. It belongs to a small family of Claude Admin API paths. Without the trailing workspace ID, `/v1/organizations/service_accounts/{service_account_id}/workspaces` takes `GET` and `POST` for explicit memberships. One level up, `/v1/organizations/service_accounts/{service_account_id}` takes `GET` to read the account and `POST` to update it. All of these calls need an `org:admin` access token and the API version header.